An agency is restoring a client's old FAQ chatbot from an archived repository. The settings file lists three model names for the Claude API: `claude-2.0`, `claude-2.1`, and `claude-3-sonnet-20240229`. The developer hoped that at least one would work as a fallback, but all three fail.

Claude 2, Claude 2.1, and Claude Sonnet 3 left service on the same schedule. They were deprecated on January 21, 2025 and retired on July 21, 2025, so none of them accepts requests.

Two replacements cover the three models. Anthropic recommends `claude-opus-4-8` for both `claude-2.0` and `claude-2.1`, and `claude-sonnet-5-5` for `claude-3-sonnet-20240229`. The developer rewrites the settings file with those two IDs and runs the client's common questions through the chatbot before relaunching it.